A figure of $49.6 million per organization per year is IDC's estimate of the developer staff-time value of the time saved with Claude Code at four U.S. organizations. It rests on an average headcount of 1,063 developers per organization among those studied. The estimate appears in the IDC Business Value Solution Brief for Claude Code, a study that Anthropic sponsored.